**Q: After updating Claude Desktop, Claude's memory stopped working outside Code. The only related thing in our config is an old `mcp__memory` entry that blocks an MCP server we named `memory`. Connected?**

Yes, that entry is the likely cause. In Claude Desktop v19.9903.0 (2026-12-10), an `mcp__memory` entry in `disabledBuiltinTools`, a setting for third-party (3P) deployments, began turning off Claude's memory outside Code. An existing entry does the same, even one that you added only to block an MCP server named `memory`. As long as `mcp__memory` stays in the list, Claude's memory outside Code stays off. For an administrator who does want that memory off, adding `mcp__memory` to `disabledBuiltinTools` is the way to do it.